`Waiting for your plugins…` and `Starting Claude Code…` are status lines that the Claude Code VS Code extension shows in a blank conversation. One of them appears after about a second when you resume a past conversation, or when one comes back after a reload, while that conversation's Claude Code process starts. The only thing to do is wait. The messages appear once the process is ready, or after 20 seconds if starting takes longer.